**Q: Coffee chat with a PM at a streaming company next week, and I don't want to ask dumb questions. Claude already made my career plan. Can it help me prep?**

It can. Continue the conversation where Claude built your plan and ask it to research the company's product philosophy and competitive positioning, then turn that into a prep sheet. The sheet can list questions that help you understand the company's challenges, along with the parts of your background worth highlighting.

A prompt along these lines works: "I'm meeting a product manager from the streaming company next week. Research the company's product philosophy and competitive positioning, and then create a prep sheet with questions to help me understand their challenges, as well as aspects of my background that are important to highlight."